**Q: How are the services in the Zoom Windows Meeting SDK organized? I keep getting lost working out where each one lives.**

They form a singleton hierarchy, a tree of services 4 levels deep. The zoom-meeting-sdk-windows skill, from the partner-built Zoom plugin in Anthropic's knowledge-work-plugins repository, documents it in `concepts/singleton-hierarchy.md`, which it describes as a navigation guide for SDK services.

In the skill's reading path for understanding the architecture, Singleton Hierarchy comes second. It follows SDK Architecture Pattern, whose first step is to get a controller using the singleton pattern. After it come Interface Methods, for the event listener pattern, and Authentication Pattern, for the service pattern.